**Q: Claude Fable 5.1 gave a confident but stale description of a developer tool it clearly half-knew. How does Anthropic's search prompt handle that case?**

It addresses half-knowledge directly. At `low` effort, Claude Fable 5.1 answers from memory more often than Claude Fable 5, so Anthropic suggests a system prompt nudge that asks for a search before answering about unfamiliar names or names from fast-moving areas like AI models and developer tools. The final sentence removes familiarity as an excuse:

```text
This holds even when you have some background on it — partial background is exactly what makes an out-of-date answer sound authoritative, so familiarity is not a reason to skip the search.
```

The reasoning matches what you saw: some background lets an outdated answer sound convincing, so a recognized name still needs checking.